**Oracle and null checks for a Claude eval**

The oracle and the null are two sanity probes for an eval of a Claude-powered app. An oracle is the set of reference answers, or an input that must pass. A null is an empty output or a constant answer. Both go through the whole pipeline, meaning the runner that executes cases plus the grader that scores them. The expected results are about 100% for the oracle and about 0% for the null.